Claude can do building work right in the conversation, according to Anthropic's November 20, 2025 article on the Claude apps. It can run analysis and create polished documents, spreadsheets and presentations. It can also help users prototype websites and interactive tools. Anthropic described these abilities as applying at the point when a user is ready to build.